**Q: I refreshed the Claude for Government admin portal and my whole Ask Claude chat vanished. Did something break?**

Nothing broke. An Ask Claude conversation is held in your browser tab, and it lasts until you reload the page or click **Start over**. Refreshing the admin portal ended it.

The Claude for Government service doesn't log or keep the questions or answers from Ask Claude, so it has no transcript of that exchange. If an answer is worth keeping, copy it before you reload. When you want a fresh conversation on purpose, click **Start over**.